25,039 input tokens, 931 output tokens and one fetched URL: for a Claude API response with these figures, only the tokens cost money. Retrieving the URL carries no extra fee, and the page content is paid for like any other tokens once it becomes part of the conversation context. The fetch count, `1` in this case, is still recorded, in the `web_fetch_requests` field under `server_tool_use` in the response's `usage` object. That field counts uses of Claude's web fetch tool.